**AI certification programs in Anthropic's life sciences guide**

Anthropic's Enterprise AI Transformation Guide for Life Sciences suggests that an organization can create its own certification programs as part of AI upskilling. Such programs validate competency through real-world assessments rather than multiple-choice tests. The guide offers certification as an additional option alongside hackathons and peer mentorship in Step 3, "Scale impact."